After editing the code that serves store tools to a hosted shopping agent, a contributor wants to confirm that the tools still behave before she opens a pull request.

The storefront-mcp-server in the anthropics/commerce-agents repository, the MCP server that a shopping agent on Managed Agents calls, comes with tests for this:

```bash
pytest shopping-agent/managed-agents/storefront-mcp-server/tests
```

The suite connects to the server over an in-memory MCP session. It exercises the server's table of tools, which has 13 entries: reads such as `search_products`, `get_product_details` and `get_orders`, the gated cart writes `add_to_cart`, `update_cart_item` and `remove_from_cart`, and the memory tools `save_memory` and `recall_memories`, among others. Running that command gives her a check of the tools as seen through an MCP session.